`load_workbook` is the openpyxl function that the xlsx skill in the excel-demo of anthropics/claude-agent-sdk-demos uses to edit an existing Excel file while preserving its formulas and formatting. A sheet is picked with `wb.active` or by name with `wb['SheetName']`, and `wb.sheetnames` supports a loop over several sheets. Rows, columns and sheets can then be added or removed:

```python
from openpyxl import load_workbook

wb = load_workbook('existing.xlsx')
sheet = wb.active  # or wb['SheetName'] for specific sheet

sheet.insert_rows(2)  # Insert row at position 2
sheet.delete_cols(3)  # Delete column 3
new_sheet = wb.create_sheet('NewSheet')

wb.save('modified.xlsx')
```